**Machine shows more run hours than planned hours. Bad data?**

Usually it is unscheduled overtime, according to the OEE reference of the daily-production-report skill in Claude for Manufacturing. One of the checks that the skill runs before reporting OEE (overall equipment effectiveness) is that run time is not greater than planned production time. If the check fails, the skill tells Claude to report it.

Planned production time is a definition configured per site: scheduled shift hours minus whatever the plant excludes, such as planned maintenance windows, breaks and scheduled changeovers. A machine that ran hours it was never scheduled for can log more run time than that figure. Availability, which is run time divided by planned production time, then rises above 100%.